Treating every Claude Compliance API 404 as confirmed deletion can wrongly write off content that still exists. A stored file ID usually stops resolving once the file is saved again, though the file is still there, and some projects are not returned by the API at all. Both behaviors apply to files and projects in the new projects experience.